**Why the recipe uses all-MiniLM-L6-v2**

all-MiniLM-L6-v2 is the SentenceTransformer embedding model that the Claude Cookbook's Python recipe "Tool search with embeddings" uses to turn tool text into vectors. Three properties led to its selection. It is lightweight and fast, with only 384 dimensions against 768+ for larger models. It runs locally and requires no API calls. It is also sufficient for tool search, although larger models can be tried for better accuracy.